**Q: Our fleet is a mix of Macs and Windows PCs. Is there one deployment guide for getting Claude onto both before the Cowork rollout?**

There are two, one per operating system. The Help Center has an article titled "Deploy Claude for Mac" and a separate one titled "Deploy Claude for Windows." With a mixed fleet you'll want both, using each for the machines it covers. Claude Academy links to the pair in the reference list on its "Set up and govern Cowork" page, which gathers material for teams rolling out Claude Cowork.